The `/v1/agents` path holds six endpoints in Claude Managed Agents (beta, header `anthropic-beta: managed-agents-2026-04-01`). They manage agents, the saved configurations that sessions reference.

```
GET  /v1/agents                       ListAgents
POST /v1/agents                       CreateAgent
GET  /v1/agents/{agent_id}            GetAgent
POST /v1/agents/{agent_id}            UpdateAgent
POST /v1/agents/{agent_id}/archive    ArchiveAgent
GET  /v1/agents/{agent_id}/versions   ListAgentVersions
```

Updates use `POST` on the agent's own path. No delete endpoint exists for agents, which leaves ArchiveAgent as the way to retire one.